Developers at a mapping startup complain to Yusuf that long Claude Code answers stop midway, always after the same amount of time. Short answers arrive intact. Their traffic passes through a company-run relay on Google Cloud.

When Claude apps gateway, the service that signs users in and forwards model requests, cuts off streaming responses after a fixed duration, the cause is the request timeout of the front end. The default depends on where the gateway runs:

| Platform | Default timeout | Fix |
| - | - | - |
| GKE Ingress (load balancer backend service) | 30 seconds | Attach a BackendConfig with a raised `timeoutSec` to the gateway Service |
| Cloud Run | 300 seconds | Deploy with `--timeout=3600` |

Yusuf times a failure at 30 seconds. His gateway runs on Google Kubernetes Engine (GKE), so he attaches the BackendConfig. On Cloud Run he would have added `--timeout=3600` to `gcloud run deploy`.